**Q: We're writing help text for users. Can we promise the Continue with Claude option on every device and every install route?**

Don't promise that, because it depends on where the person connects. In Claude for iOS and Claude for Android, Claude shows no **Continue with Claude** dialog box, the sign-up prompt offered to people who add your connector. It's also skipped when someone adds a plugin, meaning a bundle of connectors and tools, that includes your connector along with others. In that plugin case the dialog box can still appear later, during the plugin's setup. The person's account and the connector itself can suppress it too. Signing in with Claude is a beta service, so this behavior can change.